Incidents become unexplainable when accountability is ambiguous, and accountability turns ambiguous when an AI agent takes a person's delegated identity into systems the person is not watching. So argues Jason Clinton, Deputy CISO at Anthropic, who reports that the company's deployments all use either a system service account or a human credential. Those two identities form the ends, and the delegated case the middle, of what his CISO guide calls the agentic identity spectrum.